Not every contract term needs an approver's attention. When a term sits inside the fallback positions that a team has documented in its commercial-legal practice profile, no escalation is called for. Claude is instructed to hold back from escalating such terms by the escalation-flagger skill, which otherwise routes contract issues to approvers and which Anthropic publishes in the commercial-legal plugin of the claude-for-legal repository on GitHub.